An auction house has put its lot-description agent on hold until the next sale, weeks away. An administrator offers to refresh all the sessions right now, seconds after sending the stop request, "to get it out of the way."

That moment is wrong in two ways on a self-hosted Claude Managed Agents server. The agent may still be `pausing`, and idle time can keep counting through the rest of the pause. The sequence that fits is:

1. Wait until the agent's status is `paused`.
2. When it's time to resume, send an update session request with no changes, as an administrator, to each session that is idle or `paused`.
3. Unpause right after.

Without the reset, a session that is past its idle limit can lose `/workspace`, its working files, soon after the unpause.